To fetch an organization's skill usage from a shell with as little setup as possible, a Claude Enterprise organization can run one curl command that has a URL, two headers and no query string:

```bash
curl https://api.anthropic.com/v1/organizations/analytics/skills -H 'anthropic-version: 2026-10-21' -H "Authorization: Bearer $ANTHROPIC_API_KEY"
```

The first header sets the API version and the second passes a key that holds the `read:analytics` scope. This command is the minimal form of a request to Get Skill Usage, the Claude API endpoint for per-skill usage metrics.